**Each of our three Claude Tag Bundles has under 100 plugins, so no limit applies to us, right?**

One still can. A Claude Tag session loads up to 200 plugins in total across all of its Bundles, and at that point it loads no more. Three Bundles of 90 different plugins each come to 270, so a session that uses all three stops at 200. Splitting plugins among more Bundles doesn't raise that number. The session total is separate from the request limit in the Claude Tag API (beta, Claude Enterprise only), where a request that adds a plugin can hold at most 200 distinct IDs. Reading a Bundle's plugins returns everything it holds and doesn't show whether a plugin loads.